**Q: Bedrock + Claude Sonnet 4.5, 400 error after adding `eager_input_streaming` to my tool. I thought Bedrock supported it?**

Amazon Bedrock does support `eager_input_streaming`, the tool field that streams tool-input fragments as they are generated instead of buffering each parameter. However, older Bedrock deployments have returned a 400 on it. Those are the deployments of Opus 4.5 / 4.6, Sonnet 4.0 / 4.5 and Haiku 4.5, so your Sonnet 4.5 deployment is in the affected group.

Remove the field from the tool definition on any such deployment that returns the error. The tool then uses the default behavior, where each input parameter is buffered and validated before its `input_json_delta` events are emitted. Drop it only where the 400 actually appears.